**Worked trace: three pages from the Compliance API user preferences endpoint**

This trace follows a client paging through saved Claude instructions for one Claude Enterprise organization. The endpoint is in beta and needs a Compliance Access Key with `read:compliance_user_data`.

**Request 1** asks for the largest page allowed. `limit` tops out at 100 and falls back to 20 when omitted.

```bash
curl --fail-with-body -sS -G \
  "https://api.anthropic.com/v1/compliance/organizations/91012d09-e48b-438e-a489-1bebfd8fa6f9/user_preferences" \
  -H "x-api-key: $ANTHROPIC_COMPLIANCE_ACCESS_KEY" \
  -H "anthropic-version: 2026-10-21" \
  --data-urlencode "limit=100"
```

Suppose `data` holds 37 records and `has_more` is `true`. A short page is not a signal to stop, so the client saves the `next_page` token as `$NEXT_PAGE`.

**Request 2** adds `--data-urlencode "page=$NEXT_PAGE"`, with the token exactly as received. Suppose `data` is now empty while `next_page` still holds a token. Even a page with no results can precede more data, so the client continues. It also leaves the filters alone: request 1 sent neither `include_unset` nor `user_ids[]`, and sending different values for those parameters partway through would return 400 Bad Request.

**Request 3** uses the newest token and receives:

```json
{
  "data": [
    {
      "user": {
        "id": "user_01WxYzAbCdEfGhJkMnPqRsTu",
        "email_address": "priya@example.com"
      },
      "conversation_preferences": "Keep answers brief and cite sources.",
      "cowork_global_instructions": null
    }
  ],
  "has_more": false,
  "next_page": null
}
```

Here `next_page` is `null` and `has_more` is `false`. The two change together, and they mark the end of the list. Each record identifies the member under `user` and gives the claude.ai text in `conversation_preferences` and the Cowork text in `cowork_global_instructions`.